# Decision guide: where should a connector's authorization server live?

This guide is for IT teams that add a sign-in connector (a remote MCP server with a "Connect" button) to the Claude for M365 Office add-ins on a third-party platform such as Amazon Bedrock, Google Cloud Vertex AI, Microsoft Foundry, or an LLM gateway.

**Two rules hold for every OAuth option.** The authorization server uses `https`, and its `issuer`, `authorization_endpoint`, `token_endpoint`, and `registration_endpoint` share one scheme, host, and port. Metadata that points any of them elsewhere is refused. The `registration_endpoint` also has to accept RFC 7591 dynamic client registration for a public client without a secret.

**The MCP server handles sign-in itself.** Serve RFC 8414 metadata at `/.well-known/oauth-authorization-server` on the server's origin. The shared origin is then the MCP server's own.

**Your identity provider meets all the add-in's OAuth requirements.** Name it in the MCP server's RFC 9728 protected-resource metadata, which permits a different origin. Open registration is still required. The provider must serve its own metadata, by RFC 8414 or OpenID Connect Discovery, and its `issuer` must match the `authorization_servers` entry.

**Your identity provider falls short.** Run a compliant authorization server of your own, on the MCP server's origin or a separate one. Any protected-resource metadata that the MCP server publishes must name it. The add-in opens its authorization endpoint in the user's browser, and the endpoint can redirect to the provider. Your server then sends the browser to the redirect URI and issues the tokens.

**Nothing offers open registration.** `mcp_servers` has no place for a pre-registered client ID. For a server listed there, put a static credential in `headers`.